**I got through authentication with Zoom's Windows Meeting SDK. New to this: what do I actually do next to get into a meeting?**

The Zoom plugin's Windows Meeting SDK guide joins in four steps. Include `meeting_service_interface.h` for `IMeetingService`, create the service, attach a listener that implements `IMeetingServiceEvent`, fill in a `JoinParam`, and call `Join`. Compare the results of `CreateMeetingService` and `Join` with `SDKERR_SUCCESS`.

```cpp
#include <meeting_service_interface.h>

SDKError err = CreateMeetingService(&g_meetingService);
if (err != SDKERR_SUCCESS || !g_meetingService) return false;

g_meetingService->SetEvent(new MyMeetingListener());

JoinParam joinParam;
// fill in joinParam

err = g_meetingService->Join(joinParam);
if (err != SDKERR_SUCCESS) return false;
```

In this code, `g_meetingService` is an `IMeetingService*` and `MyMeetingListener` is the guide's listener class.